Two people want real spending numbers for their Claude API projects. One maintains a freight company's shipment-tracking assistant and worries that a nightly reporting job would itself add token charges. The other builds a chess-coaching bot on an individual account and can't find a way to pull reports.

Both are looking for the Usage and Cost Analytics API, which reports an organization's token counts and costs. The freight developer can query it without that worry: its requests are report reads, not model calls, so they consume no tokens. He does need the right credential, and which one depends on his organization type and platform.

The chess developer has no credential to find, because individual accounts have none. Her fallback is to estimate where the tokens go by reading the code that builds her requests.